**Is there an official directory of MCP servers, and is it stable enough to build on?**

There is one. The MCP Registry is the official centralized metadata repository for publicly accessible MCP (Model Context Protocol) servers. Its backers are major trusted contributors to the MCP ecosystem, among them Anthropic, GitHub, PulseMCP, and Microsoft.

On stability, plan with care: the MCP Registry is currently in preview. Until it reaches general availability, breaking changes or data resets may occur, so anything you build on it should tolerate both. Problems you run into should be reported as GitHub issues at https://github.com/modelcontextprotocol/registry/issues.